Primary Owner is one of the four built-in roles in Claude Enterprise, alongside Owner, Admin, and User. It holds actions that no other role can perform. The role should be kept out of day-to-day admin duty. For routine administration, each admin should receive the least-powerful role that covers their job. Whoever leads a deployment and does not hold the role should find out early who should.